Every Monday, Tomás copies ticket summaries out of his project tracker, pastes them into Claude, then adds excerpts from the team's documentation and a few files from the code repository. The routine eats half his morning.

A remote MCP (Model Context Protocol) server fits this job. These are internet-hosted servers that expose tools, prompts and resources to Claude, and they can integrate with project management tools, documentation systems, code repositories and any other API-enabled service. Tomás would look for an existing remote server from a third-party developer for each service, or have his team build one. He then adds each server's URL in Claude under Settings, "Connectors", "Add", "Add custom connector". Once a server is connected, Claude can draw on that service's context through it.